**The three keys of a deployment `schedule`**

`schedule` controls when a deployment fires sessions in Claude Managed Agents, which is in beta. It is a cron object made of `type`, set to `"cron"`, an `expression`, and a `timezone` such as `America/New_York`. The CreateDeployment request pairs it with `initial_events`, which hold the message that gives the agent its task.

```json
"schedule": {
  "type": "cron",
  "expression": "0 20 * * 5",
  "timezone": "America/New_York"
},
"initial_events": [
  { "type": "user.message", "content": [{ "type": "text", "text": "Run the weekly compliance scan." }] }
]
```